Putting an agent into a process removes some steps, adds others, and may change the flow itself. Anthropic's forward deployed engineers therefore suggest rethinking the whole workflow before any architecture is drawn, and considering early how dependent workflows will connect to it. The team decides what the agent does, what people keep and how their work changes, where human review happens, and how cases beyond the agent's ability are dealt with. Their agent playbook calls the result the target state.